**Structured wrapping with `<skill_content>` in Agent Skills**

Structured wrapping is the practice of enclosing an activated Agent Skill in identifying tags, worth considering when an agent uses a dedicated activation tool. In this example, `<skill_content>` holds the `SKILL.md` body, the skill's directory path, a note on relative paths, and a `<skill_resources>` list of bundled files:

```xml
<skill_content name="pdf-processing">
# PDF Processing

## When to use this skill
Use this skill when the user needs to work with PDF files...

[rest of SKILL.md body]

Skill directory: /home/user/.agents/skills/pdf-processing
Relative paths in this skill are relative to the skill directory.

<skill_resources>
  <file>scripts/extract.py</file>
  <file>scripts/merge.py</file>
  <file>references/pdf-spec-summary.md</file>
</skill_resources>
</skill_content>
```